A moving company's quoting tool shows Claude's packing list as it arrives over a non-blocking Java call. The code reacts only to new pieces of text, so the "Send to customer" button can't tell a finished list from one that failed midway.

For errors and completion, the Anthropic Java SDK accepts an `AsyncStreamResponse.Handler` in `subscribe()` in place of a chunk lambda. `onNext` receives each `RawMessageStreamEvent`. `onComplete` receives an `Optional<Throwable>`, which is present when something went wrong and empty when the stream ended normally.

```java
client.async().messages().createStreaming(params).subscribe(new AsyncStreamResponse.Handler<>() {
    @Override
    public void onNext(RawMessageStreamEvent chunk) {
        IO.println(chunk);
    }

    @Override
    public void onComplete(Optional<Throwable> error) {
        if (error.isPresent()) {
            throw new RuntimeException(error.get());
        } else {
            IO.println("No more chunks!");
        }
    }
});
```

The button gets enabled in the `else` branch.